# Review of a draft team note on Claude Code's Bash sandboxing

A teammate drafted four statements about Bash sandboxing, the Claude Code feature that runs Claude's shell commands under operating system limits. Each one needs a correction.

> "With the sandbox on, it's safe to open untrusted repositories."

Remove this. Bash sandboxing isn't a security boundary, and a malicious repository is one way for someone to choose the commands Claude runs and get around it, for instance by having Claude rerun a command outside the sandbox. To limit what Claude Code itself can reach, run it in a container or virtual machine.

> "Commands never leave the sandbox unless we click approve."

This describes the Manual permission mode. Claude can request an unsandboxed run, such as after a command fails, and Manual mode shows a prompt whose title in a terminal contains the word **unsandboxed**. Auto mode, `bypassPermissions` mode, or a matching allow rule can grant the same request with no prompt.

> "The sandbox controls every file Claude edits."

It covers shell commands, so a change made with `sed` runs in the sandbox by default. Built-in tools such as Read, Edit, and Write are run by Claude Code itself and aren't limited by the sandbox. Permission rules and the permission mode decide which files those tools can read or change.

> "It works on every laptop, and each developer decides whether to use it."

The supported platforms are macOS, Linux, and WSL2, so Windows developers need to run Claude Code in WSL2. The note should also say that an organization can require Bash sandboxing for a team.